Auditable artifacts, flexible access to computing resources, and integration with researchers' most-used tools and packages make up the feature set that Anthropic described for its workbench for scientists. All three belong to Claude Science, the research app whose beta Anthropic announced on June 30, 2026.